A parcel-tracking agent on Claude Sonnet 5.5 looks up shipments through tools and writes short notes between lookups. Its developer adds an option meant to control how those notes are shown, and the next call comes back with a terse complaint about extra inputs. The Claude API pattern is:

```text
thinking.{type}.{field}: Extra inputs are not permitted
```

Here `{type}` is the thinking type that the request used, and `{field}` is the unwanted companion. This 400 `invalid_request_error` means that `display`, `budget_tokens`, or `block_binding` was sent with `"disabled"` or `"between_tools"`. The agent had paired `display` with `"between_tools"`.

The fix is to send `type` alone:

```json
{
  "model": "claude-sonnet-5-5",
  "thinking": {"type": "between_tools"}
}
```

With `"between_tools"`, the notes between tool calls are progress updates, and they arrive as `thinking` blocks with summary text.